**My plugin worked fine before I copied it into my Claude Code marketplace folder. Any reason to check it again?**

Yes, and it takes one command. Validate the copy at its new location inside the marketplace directory:

```bash
claude plugin validate ./my-marketplace/plugins/my-first-plugin
```

When the plugin is valid, the output ends with `✔ Validation passed`.

The benefit is isolation. You still have to write `marketplace.json` (the catalog file), validate it, register the marketplace and install from it. If the plugin has already passed where it now sits, an error in any of those later steps points at the marketplace, and you don't have to wonder whether the plugin is at fault.